Claude's GitHub integration, which adds repository content to Claude chats and projects, comes with three recommended habits. Start small, by selecting a small subset of the codebase, to get familiar with how Claude interprets and discusses the code. Iterate and refine, by asking follow-up questions or requesting clarification when the first response doesn't fully address the question. Combine the output with human expertise: review Claude's work and use its insights as a starting point for further investigation and team discussion.